Finding out why a Claude Console workspace has not yet qualified for a program from Anthropic takes a hover: pointing at the issue marked on the workspace displays the requirement it fails. These issue markers, along with every workspace's status, appear in the Workspaces table. An organization Admin opens that table by going to Organization settings > Programs and selecting the program to load its page.